**Locked-down Windows fleet with application control. Which OpenSSH executables need allowing for Claude Desktop SSH sessions?**

Two of them. Allow the `ssh.exe` that your version check identified, and allow the `ssh-keygen.exe` beside it. The version check means running `ssh -V` as the user, then `ssh.exe -V` in `%SystemRoot%\System32\OpenSSH` and `%ProgramFiles%\OpenSSH` if needed, to find Microsoft OpenSSH 9.4 or later. If you set `sshClientPath`, the check covers that program instead. These two files are only the OpenSSH part of the policy. Claude Desktop's sign-in helpers, `claude-ssh-askpass.exe`, `claude-ssh-broker.exe`, and `claude-ssh-proxy.exe`, need to be allowed too.